# Vendored OpenShell protocol files in the openshell-policy reference

The anthropics/claude-quickstarts repository contains a reference called openshell-policy, at `managed-agents/self-hosted-sandboxes/openshell-policy/`. It builds on the neighboring `openshell/` example, which runs each Claude Managed Agents session's tools in an NVIDIA OpenShell sandbox and gives every session the same `policy.yaml`. The openshell-policy reference adds a signed ceiling on each kind of agent's network access (OpenShell calls this file a boundary policy), a proof that each sandbox's policy allows nothing the ceiling does not, and a record of every proof, decision, stop and change of policy.

Part of the reference is material taken from NVIDIA. The subdirectory `third_party/openshell/` holds four OpenShell protocol definition files. They were copied without any changes from the `proto` directory of NVIDIA OpenShell at tag `v0.1.2`, which is published at <https://github.com/NVIDIA/OpenShell/tree/v0.1.2/proto>. The files are under the Apache License 2.0, whose text is in the `LICENSE` file kept in that same subdirectory.

These definitions are the input to a code generation step. The script `scripts/gen-proto.sh` reads them and produces the Python gRPC client in `src/cmapolicy/_proto/`. gRPC is a remote procedure call framework in which client code is generated from protocol definitions, so the contents of `src/cmapolicy/_proto/` follow from the four copied files.

That dependency also determines how the reference changes OpenShell versions. Adopting a different release takes two actions: the files from that release's tag are copied into `third_party/openshell/`, and `scripts/gen-proto.sh` is run again so that the Python client is rebuilt from them.